**What a V2 session object can do**

Sending a message, streaming the reply, closing down and reporting its own ID are the four things that a V2 session offers on TypeScript Agent SDK 0.2.x. Sending is `send(message: string | SDKUserMessage): Promise<void>`, so it takes plain text or a structured user message. The reply comes from `stream(): AsyncGenerator<SDKMessage, void>`, which a `for await` loop consumes. Shutdown is `close(): void`, and the identifier is `readonly sessionId: string`. Together these members form the `SDKSession` interface, a type that Agent SDK 0.3.142 removed with the rest of the V2 session API.